**Q: Am I right that an agent connecting through the CloudBees Unify MCP Server signs in the same way I do on the CloudBees Unify website?**

Yes. The Claude marketplace listing for the CloudBees Unify MCP Server states that agents "authenticate with the same sign-in used for the web interface." The server is a connector that gives an AI agent direct access to CloudBees Unify, a DevSecOps platform for building, releasing, and securing software. The sign-in that a person uses to reach the CloudBees Unify web interface is therefore also the one through which the agent authenticates when it uses the connector.